`read:compliance_org_data` has an effect outside the Compliance API itself. A Compliance Access Key with this scope can use Claude's Admin API to read the organization's plugins and plugin marketplaces, including members' personal plugins and their files. It can also read the organization's connectors and members' connector requests, which is in beta. These Admin API reads identify members: they carry user IDs, and some carry names and email addresses.